Before moving a personal Claude account into a Team or Enterprise organization, a user with bought credits may wonder whether that money comes back. The answer depends on the purchase channel. If the purchase was made in one of the Claude mobile apps, the migration brings no refund for it, whereas credits purchased straight from Anthropic are refunded.